Structured outputs became generally available (GA) according to an Anthropic update dated February 4, 2026. The GA release covered Claude Sonnet 4.5, Claude Opus 4.5 and Claude Haiku 4.5, natively on the Claude Developer Platform and in Amazon Bedrock. Anthropic said GA adds support for more complex schemas. The feature, which makes API responses match specified JSON schemas or tool definitions, had launched in public beta on November 14, 2025.